`claude-mythos-preview` and thirteen 5-series Claude models support Messages API streaming, the incremental delivery of a response. The 5-series model IDs, by family, are:

| Family | Model IDs |
|---|---|
| Opus | `claude-opus-5-6`, `claude-opus-5-5`, `claude-opus-5` |
| Sonnet | `claude-sonnet-5-6`, `claude-sonnet-5-5`, `claude-sonnet-5` |
| Haiku | `claude-haiku-5-5` |
| Fable | `claude-fable-5-2`, `claude-fable-5-1`, `claude-fable-5` |
| Mythos | `claude-mythos-5-2`, `claude-mythos-5-1`, `claude-mythos-5` |